To send a file to Zoom so that it can be imported into a whiteboard, an integration uses the write scope `whiteboard:write:file`, or its `:admin` form `whiteboard:write:file:admin`. Fetching an imported whiteboard file back goes the other way and uses `whiteboard:read:file` or `whiteboard:read:file:admin`. Both pairings are recorded in the granular OAuth scopes reference of the Zoom plugin, a partner-built Claude plugin for Zoom integrations kept in Anthropic's knowledge-work-plugins repository, under its Whiteboard File heading.